# How to keep a privacy-legal practice profile current

In Anthropic's claude-for-legal privacy-legal plugin, the practice profile is a plain text file holding the team's positions. The cold-start-interview skill writes it to this path:

```
~/.claude/plugins/config/claude-for-legal/privacy-legal/CLAUDE.md
```

**Check it on day one.** The skill directs Claude to show a summary as soon as the profile is written. Give the most attention to the DPA playbook, the team's positions on data processing agreements, because the skill calls it "the part to check hardest" and has Claude ask whether those positions came out right.

**Pick a way to change it.** Anything answered in the interview can be revised.

- For a quick change, edit the file directly.
- For a spoken change, say something like "update my playbook to prefer X" or "change my escalation threshold to Y", and the relevant skill writes it.
- For larger changes, run one of these commands, which re-interview in full, re-interview one part, and re-check what is connected:

```
/privacy-legal:cold-start-interview --redo
/privacy-legal:cold-start-interview --redo <section>
/privacy-legal:cold-start-interview --check-integrations
```

**Know which parts tend to move.** By the skill's account, people adjust three sections most. The DPA playbook changes as a team negotiates more and hardens its positions. The regulatory footprint changes as the company enters new markets. The response timing and systems list for data subject access requests (DSARs) change with the data landscape.

**Watch for drift.** Running `/privacy-legal:policy-monitor` sweeps saved privacy impact assessments, DPA reviews and triage results for points where the privacy policy has stopped matching practice. On finding drift, it proposes edits to match reality.